The "Pin your digests" step points a Claude Enterprise MCP tunnel at images built with a forward proxy's certificate authority (CA) by editing the install's own files. On Helm that file is `values.yaml`; Docker Compose installs have `docker-compose.yaml` and `.env`. If you haven't written those files yet, the step shrinks to one task: record the repository and digest of each image that you built, and skip the file edits.